Priya runs IT for a small architecture firm and wants to keep Claude's Slack configuration in version control. Before writing anything, she wants to know what she can set. In the Anthropic Terraform provider, which is in public beta, the `anthropic_beta_claude_tag_slack_workspace` resource represents a connected Slack workspace. Its required `settings` block accepts six attributes, all optional: `enabled`, `environment_id`, `guest_policy`, `instructions`, `model` and `reply_mode`.

Optional does not mean untouched. The first apply clears any stored `enabled`, `instructions`, `model`, `environment_id` or `guest_policy` that `settings` leaves out, and the old value cannot be restored. `reply_mode` is listed too, but only a channel takes a value for it. Priya imports the workspace and runs a plan to see what is stored, then starts from this:

```terraform
resource "anthropic_beta_claude_tag_slack_workspace" "example_beta_claude_tag_slack_workspace" {
  id = "slws_01Hq8TzW5mKc2YbX7vNd4RfJ"
  settings = {
    enabled      = true
    instructions = "Keep replies short."
  }
}
```